A developer using the beta MCP connector in the Claude Messages API can set behavior once for every tool on a remote Model Context Protocol (MCP) server and then make exceptions for individual tools. The shared settings belong in the `default_config` object of the server's `mcp_toolset` entry in `tools`. Exceptions belong in `configs`, an object that maps tool names to their own configuration objects. Neither field is required. Below, tools are off across the set, and one named tool is turned on:

```json
{
  "type": "mcp_toolset",
  "mcp_server_name": "google-calendar-mcp",
  "default_config": {"enabled": false},
  "configs": {"search_events": {"enabled": true}}
}
```